**A colleague says Anthropic downloads signing keys from `prod.example.com` because that's our SPIFFE trust domain. True?**

Your colleague has merged two independent values. When SPIRE workloads authenticate to the Claude API through Workload Identity Federation, they present a JWT-SVID, a signed token carrying the workload's SPIFFE identity.

The trust domain, such as `spiffe://prod.example.com`, scopes the token's `sub` claim, which holds the workload's SPIFFE ID. The issuer URL, such as `https://oidc-discovery.prod.example.com`, is where Anthropic fetches signing keys when the issuer is registered in `discovery` mode. The two don't need to share a hostname, so you can keep the trust domain name you already have and serve SPIRE's OIDC Discovery Provider from a different host.